**The worktree-isolation guard in Claude Code**

The worktree-isolation guard checks writes and command working directories to make sure an operation doesn't reach the shared checkout, which is the main checkout outside the worktree. It applies in any Claude Code session isolated in a worktree, whether interactive or background, and in worktree-isolated subagents. The guard resolves symlinks before it checks the location. If a path can't be resolved to one verifiable location, the guard blocks the operation. Symlink resolution began in v2.1.217.